**Cluster sizing and CLI tools for the Claude Enterprise MCP tunnel stack on Kubernetes?**

Plan capacity for three pods, each requesting 1 CPU and 1 GiB of memory. Two pods run normally, and a rollout adds one more, so a cluster with room for only two falls short of the requirement.

For tooling, the deployment needs:

* `kubectl`
* Helm 3.19 or later
* cosign 3 or later, which checks the release's signatures and provenance
* OpenSSL 3

Check the installed versions before you begin, since the Helm, cosign, and OpenSSL requirements each name a version. These cover the deployment itself; the organization and its network have separate prerequisites, such as the Enterprise plan and access to MCP tunnels.